# How to require ticket numbers in Claude Code task titles

Goal: every task Claude creates has a title such as `[TICKET-123] Add feature`. The Claude Code hook event for this is `TaskCreated`, which fires as the `TaskCreate` tool is creating a task. The same event can insist on descriptions or refuse particular tasks.

**1. Write the Bash script.** A command hook gets the event as JSON on stdin, and the title is in `task_subject`.

```bash
#!/bin/bash
INPUT=$(cat)
TASK_SUBJECT=$(echo "$INPUT" | jq -r '.task_subject')

if [[ ! "$TASK_SUBJECT" =~ ^\[TICKET-[0-9]+\] ]]; then
  echo "Task subject must start with a ticket number, e.g. '[TICKET-123] Add feature'" >&2
  exit 2
fi

exit 0
```

**2. Register it without a matcher.** A matcher filters which occurrences of an event run a hook. `TaskCreated` has no matcher support, and neither does its counterpart `TaskCompleted`, so the script is called for each task.

```json
{
  "hooks": {
    "TaskCreated": [
      {
        "hooks": [
          {
            "type": "command",
            "command": "/path/to/check-ticket.sh"
          }
        ]
      }
    ]
  }
}
```

**3. Know what a rejection does.** For a title like "Implement user authentication", the regular expression fails and the script exits with code 2. Claude Code then deletes the task and hands the stderr text to Claude as the tool's error. This is why the `echo` is redirected with `>&2` and why the message includes a valid sample title. A title that matches reaches `exit 0` and is not blocked.

**Alternative.** The hook can return `{"decision": "block", "reason": "..."}` as JSON. The outcome is identical, with the task deleted and an error returned, except that the message comes from `reason`.